**Risk register: gaps a Claude Enterprise MCP tunnel leaves to you**

*Scope:* an MCP tunnel that exposes private Model Context Protocol (MCP) servers to claude.ai members as custom connectors. The tunnel gives two protections on its own. It serves no organization other than the one that created it, and TLS encrypts every request from Anthropic to `mcp-proxy`, the proxy running in our network. The entries below cover what remains.

**R1. Unauthenticated tool access.**
Cause: the tunnel performs no authentication of callers.
Treatment: require OAuth on every MCP server that has a route. If the authorization server is private as well, set up OAuth sign-in through the tunnel.

**R2. Plaintext on the final hop.**
Cause: a route, which is a name we choose mapped to one server's internal URL, may point to either HTTP or HTTPS. TLS from Anthropic ends at the proxy, so an `http://` route carries unencrypted traffic from the proxy to the server.
Treatment: list the routes that use `http://` and record a decision for each.

**R3. A former colleague's connect token.**
Cause: the connect token, which `tunnel-client` uses to connect out to Anthropic, remains valid after the person who created or deployed it departs.
Treatment: replace any connect token that person handled.

**R4. A former colleague's setup token.**
Cause: departure doesn't invalidate this token either, and it is the one used to add a certificate authority (CA) to the tunnel.
Treatment: have an Owner revoke the setup token. After the revocation, check the tunnel's CAs.